Suppliers bidding on a sourcing event run through the claude-for-manufacturing plugin are not sent the recorded prices, the names of competing bidders or how the bids ranked. The restriction is broader than those three items, since no content from the records of bids or of the buyer's decision may reach a supplier. It comes from the supplier-bid contract, which classes both the supplier bid and the selection record as internal.